A managed detection firm is choosing between Claude Fable 5.1 and Claude Mythos 5.1 for its alert-enrichment pipeline. The engineer building the comparison sheet has two columns and expects two safety reports, one per model, but keeps finding only one.

Nothing is missing. Anthropic publishes one shared system card for Claude Mythos 5.1 and Claude Fable 5.1, at https://www.anthropic.com/claude-fable-5-1-mythos-5-1-system-card. A system card is the document that reports a model's safety evaluations and deployment decisions, so the engineer can put that same link in both columns.

The pairing makes sense: Claude Mythos 5.1 is the same model as Claude Fable 5.1, with identical specifications and pricing. Access is what separates them. Only organizations verified through one of Anthropic's verification programs, the Cyber Verification Program for example, can use Claude Mythos 5.1, and the firm would request access by applying to the program covering its use case.